When health facility teams in Burkina Faso ask for changes to the International Rescue Committee's Claude-built dashboard, the updates are made in natural language by the local measurement focal point. That person said no special expertise was needed for the team to make the dashboard "speak" and direct how data was presented, describing the result as "a step forward in real-time support for decision making." The role belongs to Banny Attiey, a Measurement Advisor at the organization.